If a committed Access Transparency event were deleted or rewritten, or if an organization were shown a history unlike the one it saw earlier, checking against a saved checkpoint (a signed commitment to the log's entries) would fail. Slipping an event into already verified history is also ruled out, since entries can only be appended. The fields stored in an event's log entry, its leaf, are shown to match Anthropic's commitment byte for byte. These guarantees come from Claude Platform's beta transparency log.